**Key Relationships & Ecosystem in the Sales/BD Tear Sheet**

The tear-sheet skill in the S&P Global plugin, kept in the anthropics/financial-services repository, includes a Sales/Business Development (BD) template. A tear sheet here is a one-to-two page company briefing, and this version prepares a sales or BD team for a client meeting. Its fifth part, Key Relationships & Ecosystem, helps the rep understand the prospect's world and find angles.

The part is built from four labeled lists, each holding 3-5 names with one-line descriptors. Each list answers a different question and serves a different sales purpose:

- **Customers** are who the prospect sells to. They reveal its go-to-market and any target customers it shares with the seller.
- **Vendors / Technology** are what the prospect buys. They point to displacement or integration opportunities.
- **Partners** are who the prospect works with. They suggest co-sell angles and mutual connections.
- **Competitors** are who the prospect competes against. They supply positioning context.

A bare name is not enough. Every entry needs a descriptor in parentheses so that the rep learns what the relationship means as well as who it is with. The template illustrates the pattern with "AWS — vendor (primary cloud infrastructure)" and "Deloitte — partner (implementation for enterprise clients)".

For layout, the template suggests considering two columns, with Customers and Vendors on the left and Partners and Competitors on the right. That arrangement saves vertical space and still leaves the descriptors visible.

When the tools return no relationship data, Claude is told to note "Relationship data not available" and move on.